**Loading skills from another directory**

Skills kept in a directory other than the working directory can still reach a Claude Agent SDK session. The SDK forwards extra directories to Claude Code using `--add-dir`, and as a result the project setting source, when loaded, includes the `.claude/skills/` folder inside each of them. You supply those directories with `add_dirs` in Python or `additionalDirectories` in TypeScript.